About 2× optimistic is how early cost estimates turned out in one measured program that searched Claude model tiers and effort levels for a cheaper setting. Since the search only runs cells projected below the cost of the incumbent passing cell, estimates that flatter a cell let it through when it should have been set aside. The name for that failure is under-pruning, and it is why the model × effort walk never projects a cell's cost from priors alone.